A linked workspace, in Enterprise Frontier Safeguards (EFS) on Claude Platform, is a workspace tied to one customer's user profile. It comes with an ordering rule when that customer uses a key: the key has to be attached before any request goes through the workspace. Test requests are not an exception and have to wait as well.